**Security Interest Group and MCP file uploads**

The Security Interest Group (Security IG) is the group that the Model Context Protocol (MCP) File Uploads Working Group works with on host-side validation requirements for file content supplied by users. For general upload hygiene, the working group's anchor proposal, SEP-2356, references OWASP ASVS V5. SEP-2356 has Draft status, so it is not yet an accepted part of the MCP specification.